Volunteers at a community radio station want the final say when the scheduling agent stops before an action, such as changing the week's playlist. At night the studio is empty.

Claude Managed Agents marks such a paused call in the event stream: an `agent.tool_use` or `agent.mcp_tool_use` event whose `evaluated_permission` is `"ask"`. The Python loop answers with a `user.tool_confirmation` event that carries the paused event's `id` as `tool_use_id`:

```python
if (event.type == "agent.tool_use" or event.type == "agent.mcp_tool_use") and event.evaluated_permission == "ask":
    client.beta.sessions.events.send(
        session_id=session.id,
        events=[{
            "type": "user.tool_confirmation",
            "tool_use_id": event.id,
            "result": "allow" if approve(event) else "deny",
        }],
    )
```

`approve()` is the station developer's own function. It can ask the volunteer on duty or apply a house rule. When the run is unattended it should return `False`, so the call is denied. Answering `allow` to every paused call is never the right default.